Permission policy changes in Claude Managed Agents (beta) can be made at two levels. At the agent level, policies live in the `tools` configuration that you supply on creation, and updating the agent changes them for sessions created afterward. A session that is already running keeps the toolset configuration that it was created with. To alter the policies of such a session, update that session's tools.